While drafting a policy for a furniture-rental startup's internal tool, a developer guesses permission names from HTTP methods: every `GET` becomes a `Get` or a `List`. Only one of the tool's reads goes through.

The compliance routes on Claude Platform on AWS break that pattern. Their `aws-external-anthropic` IAM actions are:

```text
GET  /v1/compliance/activities                 ListComplianceActivities
GET  /v1/compliance/review/cases               RevealAccountComplianceReviewCases
GET  /v1/compliance/review/cases/{id}          RevealAccountComplianceReviewCases
POST /v1/compliance/review/cases/{id}/respond  RespondToAccountComplianceReviewCase
GET  /v1/compliance/review/notices             RevealAccountComplianceReviewNotices
GET  /v1/compliance/review/items/{id}          RevealAccountComplianceReviewItem
```

Reads under `/v1/compliance/review` use the verb `Reveal`, so `Get*` and `List*` wildcards don't match them, and the policy must grant the `Reveal` actions. One of those actions covers both the case list and a single case. Replying to a case needs `RespondToAccountComplianceReviewCase`. CloudTrail classifies every action here as a Management event, a control-plane operation.